Midway through a busy week, the operations lead at a fitness studio that streams classes on Zoom decides he also wants to know when recordings are ready. His app already receives meeting events, and he wonders whether adding one means waiting for some later window.

It doesn't, according to the WebSockets event reference in the Zoom plugin, a partner-built Claude plugin in Anthropic's knowledge-work-plugins repository. The reference notes: "You can modify subscriptions at any time. Changes take effect immediately."

He opens his Zoom Marketplace app, goes to **Feature** → **Event Subscriptions**, checks `recording.completed` in the WebSockets subscription, and saves. Since the change applies immediately, it makes sense for him to have a handler for `recording.completed` in place before he saves the edit.